Two IDs or one? On Amazon Bedrock, a platform serving Claude to its own end customers names both a project and its linked user profile on Enterprise Frontier Safeguards (EFS) requests. For an end customer without EFS, the project ID is dropped, and storage and review of any retained request fall to Amazon. The one ID that remains is `user_profile_id`, sent in the body for the Messages API and `InvokeModel`, or in `additionalModelRequestFields` for `Converse`.